`list()`, called on `client.files` with empty parentheses, gives a TypeScript program an async iterable, meaning a value that a `for await` loop can consume. Each pass of the loop receives one Claude Files API file object carrying `id`, `filename` and `size_bytes`. No beta header is involved, since the Files API is out of beta, but SDK 0.119.0 or later is needed. The API isn't available on Amazon Bedrock or Google Vertex AI.

```typescript
import Anthropic from "@anthropic-ai/sdk";

const client = new Anthropic();
for await (const f of client.files.list()) {
  console.log(`${f.id}: ${f.filename} (${f.size_bytes} bytes)`);
}
```